A direct database connection and PgBouncer session mode are the two alternatives to PgBouncer transaction mode, which you must leave before upgrading self-hosted Claude Managed Agents to 0.20.0. Before picking either, allow 29 connections for each server on Docker Compose, or 58 for each server on Kubernetes, in the database and in any pool. Schedule the change for a quiet time, since requests can fail while it happens. Afterward, let any restart finish and then start a session to check that the servers work.